**Is a Claude Tag transcript just Claude's replies?**

It holds much more than that. In Claude Tag, a session transcript is the record Anthropic stores of the work Claude did in a single Slack thread, channel, or direct message. It includes the messages Claude was shown in that conversation, the names of their senders, and any files attached there. When someone edits a message later, the earlier versions remain in the transcript.

Material Claude retrieved while working is captured too: Slack search results, messages it read in channels it belongs to, and data from connected tools. Finally, the transcript contains everything Claude said and everything it did during the session.